The themes brief that Claude Cowork drafted from Lena's call transcripts has sound content, but it doesn't read like the briefs her marketing team normally circulates. She also can't tell which claims deserve a second look, so she has been rechecking all of them from the top.

Two practices improve a Cowork draft. First, she drops an example she likes, such as an earlier brief that went over well, into the working folder that Cowork is pointed at; Cowork then matches its structure and voice. Second, she adds a short instruction to the prompt:

```
flag anything you're not confident about
```

With uncertain points marked in the draft, Lena knows where to look first when she reviews it.